Following a teammate's setup notes, an engineer at an airline catering firm heads to the Claude Console to generate a credential for a menu-translation service. Then he remembers that his company reaches Claude through a cloud platform, and wonders whether the notes fit his setup.

They don't. Signing in to the Claude Console, opening the API keys page and clicking **Create key** produces a Developer API key, a secret that lets code call Claude, and those steps are for the Claude API. Anyone who uses Claude through a cloud platform follows that platform's authentication steps instead.

The deciding question is how the service reaches Claude. For the Claude API, he would create a Developer API key and set `ANTHROPIC_API_KEY`. For the cloud platform that his firm uses, he follows that platform's own authentication steps.